**Code review: one call that needs different limits (Anthropic Python SDK)**

A pull request added a short greeting request to a service that already had a shared Claude API client. The author wanted this call to use a five-second timeout and five retries, and built a second client to get them:

```python
import anthropic

client = anthropic.Anthropic()
quick_client = anthropic.Anthropic(timeout=5.0, max_retries=5)
```

**Reviewer:** The values are valid. A float `timeout` is a number of seconds and replaces the 10-minute default, and `max_retries` is accepted on the client. But only one call needs them, and the SDK has `with_options()` for that. It overrides settings for a single call and leaves `client` unmodified:

```python
client.with_options(timeout=5.0, max_retries=5).messages.create(
    model="claude-opus-5-6",
    max_tokens=1024,
    messages=[{"role": "user", "content": "Hello"}],
)
```

**Author:** Will the other requests on `client` pick up the five-second limit afterwards?

**Reviewer:** No. The client isn't mutated, so they keep the 10-minute timeout and the default of 2 retries.

**Author:** I had also planned a manual loop around this call for 429 responses.

**Reviewer:** The SDK already does that. It retries 429, along with 408, 409, statuses of 500 or higher and connection errors, using exponential backoff. Your `max_retries=5` raises the count for this call. If you ever want a call with no automatic retrying, pass `max_retries=0` the same way.